Anthropic's algorithmic-art skill gives three critical guidelines for writing the algorithmic philosophy that precedes the p5.js code. The first is to avoid redundancy: each algorithmic aspect is mentioned once, and concepts are repeated only when they add new depth. The second is to emphasize craftsmanship repeatedly. The third is to leave creative space, which means being specific about the algorithmic direction while staying concise enough that the next Claude, the one that writes the code, has room for interpretive implementation choices.